`REVIEW-RUN-INCOMPLETE` and a non-zero exit code signal that a scheduled review run went past a bound; a narrowly scoped `ResultError` catch produces that outcome. The line marking completion appears only once success has been verified, and the text after `VERDICT:` comes straight from a field in the structured reply. These output rules, meant to be easy to grep, belong to the Claude Agent SDK recipe "Build a Scheduled Repository Reviewer" in the Claude Cookbooks.